Kwame maintains a browser-based coding setup for his agency, using Claude Code on the web. His environment has a list of permitted domains, and he wants to know whether that list governs a shell command that fetches a page from Anthropic's own website or documentation.

It does as of Claude Code 2.1.239. That version changed Claude Code on the web so that requests from Bash and other tools to non-API anthropic.com hosts, such as www and docs, go through the session's network proxy. Because they pass through the proxy, the environment's allowed domains apply to them.

For Kwame, this means a Bash command aimed at Anthropic's www or docs host is subject to his allowed domains. If his team needs those pages in a session, the allowed domains are what he should check. The change concerns non-API hosts.